**The `resources` field in a Bedrock List Sessions response**

`resources` is an array on each session returned by the beta List Sessions endpoint for Managed Agents on Amazon Bedrock (`GET /anthropic/v1/sessions`). It lists memory store resources and no other kind. Each entry has `type: "memory_store"`, a resource `id` of the form `sesrsc_...`, and the attached store's `memory_store_id` of the form `memstore_...`. A session whose resources are all of other kinds gets an empty array here. Retrieve the session to read every resource in full.

```json
{
  "resources": [
    {
      "id": "sesrsc_011CZkZB2nPq8yVxKdE4wQ1a",
      "memory_store_id": "memstore_01Wf3kQ8tZxB2mVr7HcJ4aNd",
      "type": "memory_store"
    }
  ]
}
```